A feature missing from Amazon Bedrock is not for that reason missing from every AWS route to Claude. Bedrock is partner-operated and offers a feature subset, and its availability limits describe Bedrock alone. The Anthropic-operated route is handled like the first-party Claude API, with some per-feature exceptions. Its Managed Agents support departs from first-party in just three respects: how self-hosted workers authenticate, the lack of memory stores on self-hosted environments, and a 6-hour cap on autonomous session running. That route is Claude Platform on AWS.